# How to route a turn to Claude Sonnet 5 when the history has system messages

A multi-model harness on the Claude API normally sends one `messages` array to every model so that replayed `thinking` blocks stay valid. Claude Sonnet 5 needs the one exception. It is not listed on the Mid-conversation system messages page, so it does not accept `role: "system"` messages inside `messages`, nor `tool_addition`, `tool_removal` or `clear_at`. The steps below apply to any unlisted model.

1. **Filter a copy for the request.** Remove only the system-role messages, and leave thinking blocks where they are.

```python
def messages_for(history, accepts_system_messages):
    if accepts_system_messages:
        return history
    return [m for m in history if m["role"] != "system"]
```

2. **Move what still applies to the top level.** Instructions and tools that remain in force go in the `system` and `tools` fields of the Sonnet 5 request.

3. **Leave the stored history whole.** The Python function above builds a new list and never changes `history`, so the system messages survive the detour.

4. **Send everything again afterward.** When the conversation reaches a model that accepts system-role messages, that request carries the full history.

5. **Check the `thinking` setting for the whole route.** A target model can reject the configuration you used elsewhere. The result is a 400 from request validation whose text names the field, which distinguishes it from a binding failure, an error about a replayed thinking block. Do not respond by editing `messages`. Pick a `thinking` setting, and message shapes, that each model on the route accepts.

A comparison of consecutive requests can flag the switch to or from Sonnet 5. When the omitted system messages are the only difference, that flag does not indicate a bug.